Chrome DevTools MCP gives Claude "full DevTools capabilities through Puppeteer and the Chrome DevTools Protocol", in the words of its Claude marketplace listing. Those are the two technologies the listing names as the route by which the plugin's capabilities reach Claude. The plugin exists so that a coding agent can control and inspect a live Chrome browser, and it supplies 29 tools for doing so.